**I'm not much of a coder and set most things up by clicking around the Console. Can I give my self-hosted deployment a memory store that way?**

Not through the form. When a Claude Managed Agents deployment targets a self-hosted environment (one where tools run in your own container), the Console's deployment form doesn't offer memory stores. The feature is still there, but you attach the `memory_store` resource with the API or an SDK.

Before asking a developer to do that, confirm two things. The worker serving the environment has to be `EnvironmentWorker` from the Python, TypeScript or Go SDK, because the `ant` CLI worker doesn't mount memory stores. And the platform matters: self-hosted environments on Claude Platform on AWS and on Claude Models on Google Cloud (Anthropic managed) can't use memory stores.